**Q: Setting up a fresh Linux box and an older MacBook for Claude Console admin work. What's the version check for `ant`, and what do I run to get the newest build?**

Print the installed version and compare it with the newest release listed at https://github.com/anthropics/anthropic-cli/releases:

```bash
ant --version
```

The check matters because signing in with the `org:admin` scope requires the latest version of the CLI. The curl installer covers macOS, Linux and WSL (Windows Subsystem for Linux), so it serves both of your machines:

```bash
curl -fsSL https://platform.claude.com/install/ant.sh | sh
```

On the MacBook, Homebrew is an alternative, using Anthropic's tap:

```bash
brew install anthropics/tap/ant
```